Fatima, an IT support technician, suspects that Claude Code on a designer's Mac is storing its login in a plaintext file and not in the encrypted login Keychain. She wants evidence before changing anything.

In the shell that the designer runs Claude Code from, she runs:

```bash
claude doctor
```

She looks for a warning that starts with `macOS Keychain is not writable`, and the report decides the next step. With no such warning, she skips ahead to logging out and back in, which stores the login in the Keychain; logging out also removes saved MCP server logins and plugin secrets. If the warning's fix says `Unlocking the Keychain won't help`, she follows that fix, and if the shell is sandboxed, she restarts the steps outside the sandbox to move the login back. A warning with any other fix means unlocking the Keychain comes next.